Marisol runs a small community garden and pays for no software. She needs a written plan for the spring planting, a short presentation for the neighborhood meeting, and a poster for the gate, and she wonders whether her unpaid Claude account covers tools for this kind of work or whether they belong only to paying customers.

Her account is enough. Anthropic's changelog announced that Claude Docs, Claude Slides, and Claude Design "are now out of beta and available on every plan, including Free." Leaving beta means the three are no longer offered as a trial release. Because availability extends to every plan, Marisol does not need to upgrade to reach them. On the Free plan she has access to Claude Docs, Claude Slides, and Claude Design, the same three products that Anthropic made available across its paid plans.